`User-Agent` is present on every model call and every request to list models that a self-hosted Claude Managed Agents server sends. Its value gives the server software's name and version, and it does not single out your deployment. On Claude API calls, however, your organization is identified by the server's credential. Anthropic can count usage of self-hosted Managed Agents from this header wherever it reaches Anthropic, for example on calls to the Claude API and to Microsoft Foundry.